A gardening-advice app has a settings file with one line left blank: which model should consolidate the agent's notes about each customer's plants. The developer assumes any Claude model ID will do.

For dreams in Claude Managed Agents, the choice is narrower. A dream (research preview, Claude API) reorganizes a memory store using past session transcripts, and the `model` given at creation runs that dreaming pipeline. Only these models are supported:

- Fable: `claude-fable-5-2`, `claude-fable-5-1`, `claude-fable-5`
- Opus: `claude-opus-5-6`, `claude-opus-5-5`, `claude-opus-5`, `claude-opus-4-8`, `claude-opus-4-7`
- Sonnet: `claude-sonnet-5-6`, `claude-sonnet-5-5`, `claude-sonnet-5`, `claude-sonnet-4-6`
- Haiku: `claude-haiku-5-5`

She fills the blank with one of these thirteen IDs, for example `claude-opus-5-6`, and passes it as `model` when she creates the dream.